Suppose a Claude Enterprise member is in two groups and each group has its own spend cap. Either the higher or the lower of those two per-member limits can apply, and the organization picks which. Group permissions work differently, since under their union rule the broader grant wins every time. For spend, the answer comes from one setting that covers the whole organization and should be set on purpose: Multi-group spend limit, located under Spending defaults.